**Reading the first result of a before-and-after comparison**

When old and new thinking configurations are compared on Claude Opus 4.6, the first request under the new configuration has a known quirk: it gets no cache hit. That is expected behavior for the Claude API. The request used to carry `"enabled"` and a `budget_tokens` value, it now carries `"adaptive"`, and thinking settings count toward the prompt that was cached. The miss on that first call comes from the prompt cache seeing changed settings after the move from extended thinking to adaptive thinking.